Outtake's engineers ran real cyber investigations themselves before building any part of the Recon Agent, their autonomous investigator on Claude. They also pulled domain expertise from customers and design partners. The goal, Anthropic's July 2026 article says, was to define what "good" looks like: what evidence matters, how to organize it, and what separates an actionable conclusion from a guess. Jack Hayford, engineering lead for Outtake's agent platform, said: "The most important thing about building long running agents is that you really have to understand what does good look like?"